Custom tier limits on the Claude API are for needs above the Scale usage tier, and the way to ask is to contact sales through the Rate limits page of the Claude Console (`platform.claude.com/spending/rate-limits`). Two platforms follow another route. Organizations on Claude Models on Google Cloud (Anthropic managed) or Claude Platform on AWS use **Request higher limits** on the same page, provided that the option appears for them.